Arjun prepares a monthly report of Claude Code usage per employee. For activity from the company's Claude Tag channels, the user columns don't line up with the colleagues he knows were asking Claude for help, and he suspects a broken export.

The export may be fine. In Claude Tag channel sessions, Claude works as the organization's shared identity. As a result, the `user.*` attributes in Claude Code's OpenTelemetry data, such as `user.account_uuid` and `user.account_id`, might not identify the person who tagged Claude.

Arjun can report channel activity as its own category instead of assigning it to individuals. With `OTEL_METRICS_INCLUDE_ENTRYPOINT=true` set in the shared cloud environment's variables, metrics and events carry `app.entrypoint`, whose value is `claude-in-slack` for Claude Tag sessions. Grouping on `ccr.session.id`, the cloud session identifier, then tells those sessions apart.